**Filling in an MCP server's project key form from PowerShell**

Answering an MCP server's one-field form automatically on Windows takes three steps in PowerShell: read the JSON request with `ConvertFrom-Json`, check that the schema's sole property is `project_key`, and emit the reply through `ConvertTo-Json -Depth 3`. Forms with other fields get no output and so reach the user's dialog.

```powershell
$request = [Console]::In.ReadToEnd() | ConvertFrom-Json
$fields = @($request.requested_schema.properties.PSObject.Properties.Name)

if ($fields.Count -eq 1 -and $fields[0] -eq 'project_key') {
  @{ hookSpecificOutput = @{ hookEventName = "Elicitation"; action = "accept"; content = @{ project_key = "DOCS" } } } | ConvertTo-Json -Depth 3
}
```

Claude Code runs such a script as an Elicitation hook, its event for mid-task input requests.